One million output tokens at $50 cost five times as much as one million input tokens at $10. Sending the work through the Batch API halves both amounts, since batch requests are discounted by 50% on input and on output. These are the rates for Claude Mythos 5, Anthropic's verification-required model for defensive cybersecurity work.